An inference provider, in self-hosted Claude Managed Agents, is what the server uses to call models. For risk detection, the feature that reviews agent sessions, the provider has two roles. It is the route by which each review reaches Claude Haiku 5.5, and it is the party that bills you for those calls. When the calls are priced on the Claude API, the Model pricing page gives the rates for Claude Haiku 5.5.